Before contacting support about a Claude API call that misbehaved, find the value that singles out that call, something like `req_018EeWyXxfu5pfWkrYcMdjWG`. Supplying it speeds up resolution. Every response has one, and each is unique. When the call returned an error, the body repeats it under `request_id`; on any response, successful or not, it sits in the `request-id` header. This value is the request ID.